**Q: I'm parsing responses and only handle `char_location` and `page_location`. What comes back when I supply my own chunks?**

Supplying your own chunks means using a custom content document, and its citations in the Claude API have `"type": "content_block_location"`. The other two types come from plain text and PDF documents respectively.

In the Claude Cookbook's example output, each such citation appears in the `citations` array of a response text block, with `cited_text` and `document_title` fields. Shortened here:

```json
{
  "type": "text",
  "text": "You should receive an email with your tracking number...",
  "citations": [
    {
      "type": "content_block_location",
      "cited_text": "Once your order ships, you'll receive an email...",
      "document_title": "Order Tracking Information"
    }
  ]
}
```

In that example the article was sent as one chunk, so the unshortened `cited_text` is the entire article.